**Q: Metaview plugin for Claude: how many tools, and what are some of them?**

The Claude marketplace listing for Metaview, a recruiting platform, names 16 tools. Five of them are:

```
get_user_context
search_conversations
group_conversations
get_chart_data
get_enrichment_status
```

Two of these, `search_conversations` and `group_conversations`, have conversations in their names, and the listing says the plugin lets users query conversations. The other eleven tools are three with fields in their names, two with reports, five with sequences, and one called `list_send_on_behalf_permissions`. The listing gives each tool by name only.